**The board isn't meeting; the directors will approve this in writing instead. What should I run in the corporate-legal plugin?**

Use the separate command for written consents in lieu of a meeting:

```
/corporate-legal:written-consent
```

The board-minutes skill in Anthropic's corporate-legal plugin (repository anthropics/claude-for-legal) directs the drafting of these consents to that command. According to the board-minutes skill, the written-consent skill handles three things: precedent search, state-law confirmation, and the scope warning for major one-off actions. A written consent in lieu of a meeting is the document used in place of holding a meeting.